**Every walkthrough mentions a Request higher limits button. My Claude Console for Claude Platform on AWS only offers "Contact sales." What's hiding it?**

Two things can produce that on the **Rate limits** page. First, check the IAM principal you signed in with. It needs `aws-external-anthropic:ListAccountRateLimitIncreaseRequests` to see the button, and when the action is missing, the page swaps in **Contact sales** without showing any error message.

Second, check your organization's setup. An organization with HIPAA readiness enabled, a Zero Data Retention (ZDR) arrangement, or customer-managed encryption keys (CMEK) turned on can't use the form, whatever its IAM permissions are. A missing action is fixed in your IAM policy. In the second case, send the request to your Anthropic account representative or Anthropic support.